A developer at a small travel agency keeps an inventory of everything his team adds to Claude. A colleague wants Claude to help find concerts and festivals for customers, and the developer needs to record exactly which tools the add-on brings with it.

The add-on is Fever Event Discovery, listed in the Claude marketplace for discovering live entertainment events worldwide through Fever. Its listing names two tools:

- `search_cities`
- `search_events`

His inventory entry therefore has two lines, one for `search_cities` and one for `search_events`. To describe what the plugin does overall, he can use the listing's own account: it searches events by city, date, location, or keyword, filters them by popularity, price, rating, or proximity, and gives details including schedules, venues, ratings, and pricing. Once the entry is written, his colleague can select "Add to Claude" on the Fever Event Discovery page.